Federated agent access in Claude Tag gives Claude connections to gateways, AWS roles, Google Cloud identities, and authorization servers. Claude can use these federated connections in Slack channels, where it acts under your organization's agent identity. They aren't available in one-to-one direct messages from members who have connected a Claude account. Those conversations run on the individual's own claude.ai account instead of the organization's agent identity.